Working with subaccounts' invoice reports, checking upcoming renewals and editing billing details in Zoom each map to a master-only scope. Downloading the reports is `billing:read:download_invoice_reports:master` and deleting a report is `billing:delete:invoice_report:master`. Listing accounts with upcoming renewals is `billing:read:list_upcoming_renewal_accounts:master`, and updating billing information is `billing:update:billing_information:master`, even though reading billing information also has an `:admin` scope. The Zoom Billing table in the Zoom plugin's granular scopes reference, in Anthropic's knowledge-work-plugins repository, gives these mappings.